**We run Sonnet 5.5 in Claude Code through Amazon Bedrock and never touch Opus, so I can skip the Opus environment variable when enabling fallback for flagged requests, right?**

No, set it anyway. Automatic fallback is the Claude Code feature that re-runs a request on another model after a safety classifier flags it. To enable it on Amazon Bedrock, Google Cloud's Agent Platform, or Microsoft Foundry, set the `ANTHROPIC_DEFAULT_OPUS_MODEL` environment variable to an Opus model ID. That applies to Fable and Sonnet sessions too. Any flagged request that falls back to Opus re-runs on the version you put there.

The variable is the first step only, and the rest depends on your session's model. For Sonnet 5.5 or later, start the session with the full model ID and set `ANTHROPIC_DEFAULT_SONNET_MODEL` to another Sonnet model's ID.